Side by side, the two copies looked inconsistent. A developer at a comic-book subscription service compared an Anthropic access event from the API with its raw log record and found a `parent` key that the API response never had.

Nothing is corrupted. Claude Platform's Access Transparency transparency log (beta) gives the nested objects in a leaf, the hashed record of an event, an exact shape. When the event served by the Compliance API's Activity Feed carries `actor`, the leaf's object has exactly `type` and `email_address`. When it carries `resource_details`, the object has exactly `type`, `id` and `parent`. Both `actor.email_address` and `resource_details.parent` are always `null`.

Served:

```json
{"type": "message", "id": "msg_01HXAMPLE12345678"}
```

In the leaf:

```json
{"id":"msg_01HXAMPLE12345678","parent":null,"type":"message"}
```

Rebuild code has to add that `parent` key itself. If the event omits a whole object or serves it as `null`, the leaf holds one `null` in its place.